The Java backend of a comic-strip captioning tool adds one to a counter each time the agent declines a panel. The total is too high on some days and too low on others.

Claude Managed Agents (beta) reports a refusal in `stop_details` on idle events. Java and PHP call the field `stopDetails`; C# and Go call it `StopDetails`. In a session with async tools, what it contains depends on the idle reason:

- **`requires_action`** (a call waits on you): the refusal is reported even when it gave no category or explanation.
- **`end_turn`:** the refusal is reported only if it gave a category or an explanation, which accounts for undercounts.

Overcounts come from repetition, since later idle events can carry the same refusal until the next model request. The counter should increase once for such a run of events, not once per event.